# Design note: a timeline of Claude project configuration from Compliance API activities

**Goal.** Turn activities from `GET /v1/compliance/activities` into readable timeline rows for two parts of Claude project configuration: sync sources, which are connected to a project's knowledge base, and tag keys, such as a cost code.

**Sync source rows.** The verb comes from the activity type: `claude_project_sync_source_created` reads "connected", `claude_project_sync_source_deleted` reads "disconnected", and `claude_project_sync_source_updated` reads "configuration updated". The columns `claude_project_id`, `claude_project_sync_source_id` and `provider` can be mandatory, since all three types carry them. Two columns must allow empty values. `resource_descriptor` is optional on created and updated activities, the boolean `config_changed` is optional on updated activities only, and deleted activities have neither.

**Tag key rows.** One type, `claude_project_tag_key_updated`, covers several changes, so the wording comes from its `action` field, as in this Python mapping:

```python
LABELS = {
    "archived": "closed to new values on projects",
    "unarchived": "active again",
    "prompt_on_new_projects_updated": "new-project prompt setting changed",
    "allow_on_chats_and_sessions_updated": "allow setting changed",
    "require_on_chats_and_sessions_updated": "require setting changed",
    "allowed_values_changed": "switched between any value and list only",
    "unspecified": "change unspecified",
}
```

These seven keys are the possible values of `action`.

**Wording decisions.** The `archived` label avoids "removed": the key can no longer be given a new value on a project, yet projects keep the value they have. `unarchived` marks the archived key's return to active use. `prompt_on_new_projects_updated` concerns asking for a value on new projects, whereas the allow and require actions concern using the key on chats and sessions. `allowed_values_changed` covers the switch in either direction between accepting any value and accepting only values from the key's list.